Late in a freelance project, Kwame is wiring video calls into a fitness studio's app. He has created a meeting through Zoom's REST API and holds its link, and he plans to hand that link to the embedded meeting component so that members join from inside the app.

That plan matches a common mistake named in the meeting-links guide of the Zoom plugin for Claude, a partner-built plugin in Anthropic's knowledge-work-plugins repository: "Treating REST `join_url` as a way to join via SDK." In the guide, the `join_url` is the meeting link for sending a user to the Zoom client or Zoom web client. The Meeting SDK is the separate choice for embedding a meeting inside an app.

Since the studio needs embedding, Kwame should take the Meeting SDK path. The guide assigns that work to the `zoom-meeting-sdk` skill and links to `rest-api/concepts/meeting-urls-and-sdk-joining.md`.